An insurance software vendor wants one chart of why Claude declines work across its products, which include direct message calls, requests retried on backup models, and long-running agents. The developer began writing three translation tables, one per product.

A single table is enough, because Claude Platform uses the same refusal category values in all three places:

| Where | Field |
| --- | --- |
| `messages` in the API reference | `refusal_stop_details.category` |
| A `fallback` block | `trigger.category` |
| A Managed Agents idle event | `stop_details.category` |

Only the field path changes. A value such as `cyber` or `general_harms` can go into the same database column whichever field supplied it. More values can be added to the set, so the column should accept unfamiliar strings, and the chart should have a bucket for them.